A team that learns partway through an AI pilot that its data isn't structured for AI applications is advised to keep the pilot running. It can begin with the subsets of data that are in better shape and improve wider data practices in parallel, or it can put AI to work helping clean and structure the troublesome data. This response to data quality and availability issues comes from Anthropic's Enterprise AI Transformation Guide.